**Turned on `clear_tool_uses_20250919` in the Claude API. Prompt is at 60k tokens, nothing cleared. Bug?**

Probably not. Tool result clearing, part of the beta context editing feature (header `context-management-2025-06-27`), waits until the prompt exceeds a threshold called `trigger`. When you omit it, that threshold is 100,000 input tokens, so a 60,000-token prompt is left alone.

Set `trigger` yourself to start sooner. It accepts a value measured in either `input_tokens` or `tool_uses`, so you can tie activation to prompt size or to the number of tool uses. This Python configuration begins clearing once the prompt goes past 30,000 input tokens:

```python
context_management = {
    "edits": [
        {
            "type": "clear_tool_uses_20250919",
            "trigger": {"type": "input_tokens", "value": 30000},
        }
    ]
}
```